**`max_content_tokens` on `web_fetch_20250910`**

`max_content_tokens` is an optional number, with a minimum of 1, on the web fetch tool `web_fetch_20250910` in the Claude API beta Messages endpoint. It sets the maximum number of tokens used by including web page text content in the context. Two caveats apply: the limit is approximate, and it does not cover binary content such as PDFs.

```json
{"type": "web_fetch_20250910", "name": "web_fetch", "max_content_tokens": 20000}
```